**Worked example: asking why a file changed, with the Diversion plugin for Claude Code**

Suppose a developer works in a `.git/` repository that is continuously synced to Diversion, and a teammate uses Claude Code on the same project with the Diversion plugin.

*The teammate's setup.* The plugin does not record sessions out of the box, because recording is off by default. The teammate enabled it by running the following command, switching on "Record sessions", and then restarting Claude Code.

```
/plugin configure diversion@diversion
```

*The question.* Later, the developer opens a file, sees a function that was rewritten, and wants to know the reason. The plugin's command for this is `/ask`, which investigates the AI conversations behind commits, files or features.

```
/ask
```

*The investigation.* A sub-agent carries out the work. It blames files, which means tracing their lines to the commits responsible for them. It walks the commit log. For any commits it discovers along the way, it fetches the linked Claude Code transcripts, the records of the conversations tied to those commits.

*The matching component.* Since this repository is a Git workspace, the relevant included component is ask-analyst-git. It is the Git-workspace counterpart of the plugin's ask-analyst component, and it is meant for requests that require reading the AI conversations captured for commits in a `.git/` repository continuously synced to Diversion. The developer's question about the rewritten function fits that description.